How can an agent keep moving on routine work and still stop before doing damage? One approach for Claude Opus 4.6 is to draw the line by consequence. A step that stays local and can be undone, such as a file edit or a test run, is encouraged. A step that could destroy something, is hard to roll back, or reaches a shared system needs the user's go-ahead first. Anthropic's autonomy-and-safety sample prompt sets this rule and begins with "Consider the reversibility and potential impact of your actions."